Suppose an admin fetches a limit by ID from the Claude Enterprise Spend Limits API and finds no number on it. That reveals only that no numeric spend limit is configured on that row, not whether the member may spend freely. The answer is on the member's row from `GET /v1/organizations/spend_limits/effective`. Unlimited shows up there as `null`, while a member confined to the plan's included usage shows `"0"`. In both rows the field being read is `amount`.